Moving a token count request between platforms can require a different `model` value. On the Claude API and on Claude Platform on AWS, the `count_tokens` body names the model without any prefix:

```json
{"model": "claude-opus-5-5", "messages": [{"role": "user", "content": "Hello, world"}]}
```

Sending the equivalent request to Amazon Bedrock means putting `anthropic.` in front of the ID, which gives `anthropic.claude-opus-5-5`.